Dmitri's team writes everything in Go and cannot import Python packages, but it wants a merchant assistant that follows Anthropic's reference design.

For any language other than Python, the commerce-builder plugin's `/scaffold-commerce-agent` command has the `anthropics/commerce-agents` packages ported module by module, keeping the names. The tools module follows `tools/registry.py` in the same order. The other modules are config, prompt, backend, fencing, gates, presentation, executor, streaming and, for a merchant agent, changes.

Tests come across too: `test_prompt.py` and `test_gates.py` from the role's `core/tests/` (with fixtures in the repo-root `conftest.py`), `commerce-common/tests/test_fencing.py`, and `FakeClient` from `commerce-common/commerce_common/testing.py`. One choice is left to the port: whether it emits `ui_partial` events, whose parsing lives in `parse_partial_json` in `streaming.py`.